**No single cache read rate fits every Claude model**

Prompt caching reads cost a share of a model's base input price, and that share varies. It is 5% on Claude Opus 5.5 and Claude Opus 5.6, 2.5% on Claude Fable 5.2, and 10% on models without a lower rate. A developer comparing costs across models therefore needs the rates for each one. Prompt caching rates, batch discounts and the rest of the full price list are collected on the Claude Platform Pricing page at https://platform.claude.com/docs/en/about-claude/pricing.